**Q: Hours per week if I agree to be our Claude Code champion? Need a number for my manager.**

The Claude Code champion kit from the Claude Help Center budgets minutes for each activity, and all of it is meant to fit inside a normal working week:

| Activity | Time per week |
| --- | --- |
| Posting wins and prompts | About 15 minutes |
| Answering questions in a shared channel | About 20 minutes |
| Hosting a weekly show-and-tell thread | About 5 minutes |
| Optional pairing or walkthroughs | 0–30 minutes |

The three regular activities add up to about 40 minutes, and pairing can add as much as 30 more. Tell your manager that the champion role, meaning the engineer who helps teammates adopt Claude Code, should stay a multiplier on existing work and should not grow into a support duty.